# Worked example: a PowerShell status line for Claude Code

A Windows developer wants the Claude Code status line, the bar at the bottom of the interface that displays a script's output, to show the folder name, the model and the share of the context window in use. She saves this as `C:/Users/username/.claude/statusline.ps1`:

```powershell
$input_json = $input | Out-String | ConvertFrom-Json
$cwd = $input_json.cwd
$model = $input_json.model.display_name
$used = $input_json.context_window.used_percentage
$dirname = Split-Path $cwd -Leaf

if ($used) {
    Write-Host "$dirname [$model] ctx: $used%"
} else {
    Write-Host "$dirname [$model]"
}
```

The first line turns the JSON session data that Claude Code sends on stdin into an object. `Split-Path $cwd -Leaf` keeps only the folder name, and `Write-Host` prints the result.

Her `settings.json` launches the script through `powershell`, a form that works whether Claude Code routes the command through Git Bash or PowerShell:

```json
{
  "statusLine": {
    "type": "command",
    "command": "powershell -NoProfile -File C:/Users/username/.claude/statusline.ps1"
  }
}
```

At the start of a session the bar shows no percentage. Fields may be `null` until the first API response completes, and the `else` branch covers that case. A script that parses with jq would use a fallback such as `// 0` for the same purpose. Had the value stayed empty after multiple messages, the next step would be restarting Claude Code.

Later she runs `/context` and sees a higher figure than the bar shows. The two measure slightly different things: the status line reports counts from the last API response, while `/context` adds an estimate for messages added since then, so it can read higher until the next response. Her script already reads `used_percentage`, the simplest accurate measure of context state.